A user asks Claude to audit a repository, the model calls a tool, and the client sends back the result in another Claude API request. Several requests may pass this way, yet all of the work answers one user message that contained no tool results. For task budgets, a beta feature, that whole span is what the token allowance covers, and it is named an agentic turn or agentic loop.